A request like "Go through these five interview notes and pull out the top themes, with a quote for each" states a result and leaves the steps open. Claude fills them in, reading files, running code, or searching the web as the work requires, then assembling what it found. The user can have other tasks going in parallel. Handing over a whole task from any conversation, with no mode selected, is how the new Claude experience works, now that Claude Cowork and chat are one. It reaches Pro, Max, and Ultra accounts in stages, and Team and Enterprise plans where Chat and Cowork unified is on.